**Where the bio-research plugin covers spatial transcriptomics with scvi-tools**

A researcher who wants to deconvolve spatial transcriptomics spots into cell types, or to build a spatial model of gene expression, has two scvi-tools methods to choose from: DestVI handles the first job and resolVI the second. Anthropic documents both workflows in one file of the bio-research plugin. In the anthropics/knowledge-work-plugins repository on GitHub, its full path is `bio-research/skills/scvi-tools/references/spatial_deconvolution.md`, which places it among the references of the plugin's scvi-tools skill.